Data Access logs in Cloud Audit Logs are what to turn on to audit Skills API requests on Claude Models on Google Cloud (Anthropic managed). The Skills API manages Agent Skills and their versions. These logs can miss actions taken in the Claude Console. To cover those, turn on the Compliance API and use its Activity Feed.